**Troubleshooting: an MCP client and server disagree about a tool schema**

**Symptom.** Validation fails between a Model Context Protocol (MCP) client and server over a tool schema that was written for JSON Schema draft-07 and has no `$schema` field.

**Likely cause.** The two sides are assuming different JSON Schema versions, known as dialects. This problem motivated SEP-1613, created on 2025-10-06. At that time the MCP specification named no version for embedded schemas, and implementations were divided between draft-07 and 2020-12. The results were validation failures, SDK ecosystems that drifted apart, and version choices made arbitrarily by developers.

**What the rule says.** Under SEP-1613, a schema embedded in an MCP message that lacks `$schema` MUST conform to JSON Schema 2020-12. A client MUST validate each schema by its declared dialect, or by the default when none is declared, and MUST support 2020-12 at a minimum. A client that applies 2020-12 to an unlabeled schema is therefore following the proposal.

**What to look for.** Two draft-07 patterns may need migration:

- the `dependencies` keyword, which becomes `dependentSchemas` plus `dependentRequired`
- positional array validation, which becomes `prefixItems`

**Fix.** For the transition period, add this field at the top level of the affected schema:

```json
"$schema": "http://json-schema.org/draft-07/schema#"
```

Afterward, update the schema to 2020-12 features. SEP-1613 requires clients to support at least 2020-12 and names no other dialect as mandatory.

**Caveat.** SEP-1613 is a historical record of the accepted design. The current MCP specification and its changelog govern what is required today.